`/product-legal:launch-review [PRD or ticket]` is the command in Anthropic's claude-for-legal Product Counsel Plugin that runs a full launch review. It takes a PRD or a ticket and checks the launch against the company's framework category by category, calibrated to that company, and the result includes action items. A review of ticket PROJ-1234 looks like this:

```
/product-legal:launch-review PROJ-1234
```